# Worked example: reading `tool_info` for an MCP tool

With Inference hooks (Claude Enterprise only), your AI security server returns an allow or deny verdict on tool call frames, the signed requests that list Claude's tool calls. Here is one `tool_use` block from such a frame:

```json
{
  "type": "tool_use",
  "id": "toolu_01GhIjKlMnOpQrStUvWxYzAb",
  "tool_name": "crm_search",
  "input": {"query": "accounts renewing in Q4"},
  "tool_info": {
    "type": "third_party",
    "toolset_name": "crm",
    "origin": "https://mcp.crm.example.com",
    "verified_origin": true
  }
}
```

Start with `tool_info.type`, the one field every tool has. Its values:

| Value | Who runs or provides the tool |
| --- | --- |
| `"platform"` | The Claude API, while serving the request |
| `"application"` | Anthropic, as part of the requesting application |
| `"third_party"` | A server Anthropic knows of, such as a connector or MCP server |
| `"client"` | Any other tool, usually run by the application calling Claude |

So `crm_search` lives on a known server, which Anthropic hasn't necessarily vetted. Nothing in `tool_info` says what the tool can reach.

Next, `toolset_name` labels the server or tool group as `crm`. Some tools have it, and it isn't a stable identifier.

The `origin` gives the scheme, host and any non-default port of the server's URL. Other blocks may show a private or local address, `localhost` included, or omit the field, which means unknown and not safe. Wherever `origin` appears, `verified_origin` does too. Here it is `true`, so Anthropic connects to that server itself. A `false` would mean only that Anthropic hasn't confirmed the origin.

Finally, `tool_type` is absent. That field holds the versioned type of a tool Anthropic defines, such as `web_search_20250305`, on all platform tools and some client tools, and it should be matched exactly. Fields that don't apply or aren't known are dropped instead of set to `null`.